An office manager, new to her company, is setting up a plugin template with Claude in Cowork. Claude asks for the team's workspace ID. She has no idea what it is and worries that skipping the question will leave a made-up value in the plugin.

It won't, if Claude follows the cowork-plugin-customizer skill in Anthropic's knowledge-work-plugins repository. The skill says that when the user doesn't know an answer or skips a question, Claude leaves the value unchanged. In generic setup, where the plugin is a template containing `~~`-prefixed placeholders such as `~~Jira` that mark spots needing real values, Claude leaves the placeholder in place. This matches the skill's wider rule against assuming "industry standard" defaults. She can press the Skip button that AskUserQuestion always shows, and that item stays as it was.